**Feature spec: clickable figure captions in a PDF reader, located by Claude**

*Goal.* The reader draws a clickable box over every figure caption in scanned technical reports. A standard-tier Claude model (any model other than Claude 4.7 and later; limits 1568 px on the long edge and 1568 visual tokens) supplies the boxes through the Claude API.

*Requirement 1: render pages locally.* PDFs are not sent for this feature. Their pages are rasterized server-side at sizes we don't control, so returned coordinates cannot be reliably mapped back to a page. Our renderer turns each page into an image of known dimensions.

*Requirement 2: size by tokens as well as by edge.* The renderer's current output is 1075x1520. Both sides are below 1568 px, yet `ceil(1075 / 28) * ceil(1520 / 28)` is 2145 visual tokens, and the model would shrink the page to 924x1307.

*Requirement 3: send the final size.* Each page is resized to 924x1307 before upload. This is more reliable than correcting afterward, since coordinates then apply unchanged to the uploaded image. The reader displays the 1075x1520 rendering, so boxes are still multiplied by 1075/924 horizontally and 1520/1307 vertically.

*Requirement 4: fail loudly.* An oversized image is normally resized silently. Every image block carries this setting:

```json
"transformations": {"oversized_image": "error"}
```

A page that would have been resized returns a 400 naming the size that fits, which exposes any renderer change that produces pages over the limits.

*Requirement 5: prompt for pixels.* The reader stores boxes on a 0 to 1000 scale so that they survive zooming. The prompt still requests absolute pixel coordinates, because Claude models on either tier do poorly with normalized ones, and our code performs the normalization.